For a passport or ID photo in the US, Canada, India, China, Japan or Australia format, or in the combined EU/UK/Italy format, the Claude marketplace has a plugin that supports all of them. That plugin is Passport & ID Photo, which takes a picture from a MegaScenes library and crops and sizes it to whichever of these formats is chosen.